**Q: I keep seeing "Claude for Work" mentioned. Is that just another name for Claude Pro when you use it at your job?**

No. Claude for Work means an organization's Team or Enterprise plan. Anthropic classes it as a commercial product, in the same group as the Anthropic API. Claude Pro sits in the other group, the consumer products, together with Claude Free and Claude Max. Accounts on Free, Pro or Max remain consumer accounts when they use Claude Code.

The split matters when you look up privacy information. Anthropic documents privacy for the consumer plans separately from privacy for commercial products, so guidance about who manages a team's data on a Team or Enterprise plan describes Claude for Work accounts and is not the guidance for a Pro subscription.